A tooling developer publishes a Claude Code plugin that depends on a small helper program for checking translation files. Her README asks users to download that helper separately, and half of the support questions come from people who skipped that step.

Since Claude Code 2.1.91, released April 2, 2026, a plugin can carry its own executables. She places the helper in the plugin's `bin/` directory:

```
bin/check-translations
```

From the Bash tool, the executable can then be invoked as a bare command, simply `check-translations`, with no path in front. The file name here is her own invention; what Claude Code defines is the `bin/` location. Her README should name 2.1.91 as the version that introduced this, for users on older installs.